A disposable macOS virtual machine is where the agent from Anthropic's computer-use-best-practices quickstart is supposed to run, according to its README in anthropics/claude-quickstarts. Hosting one takes software that supports macOS guests. The quickstart's authors mention what they use internally for the job while disclaiming any affiliation and any endorsement over alternatives. The two tools they list are UTM (https://mac.getutm.app/) and Parallels (https://www.parallels.com/).